`.budget(BetaManagedAgentsBudget::limit(cap))`, chained onto `SessionCreateParams` in the Anthropic Rust SDK, puts a ceiling on what a Claude Managed Agents (beta) session spends. The `cap` argument is a `BetaMonetaryAmount`, and its amount counts cents: "2500" means $25.00 and "500" means $5. This setting has to be part of the creation request, because a budget can't be added to a session afterwards.

```rust
let cap = BetaMonetaryAmount::builder().amount("2500").currency(BetaCurrency::Usd).build();
let params = SessionCreateParams::builder()
    .agent(&agent_id)
    .environment_id(&environment_id)
    .build()
    .budget(BetaManagedAgentsBudget::limit(cap));
```